**Contents of a member notice before a Claude Enterprise domain claim**

The notice that admins send before a Claude Enterprise domain claim, which brings accounts on the company's email domain into the organization, should cover these points:

- The claim date and the 30-day window that starts then.
- The choice between bringing existing conversations and projects or starting fresh.
- A warning to save anything members rely on, because custom skills and connected apps won't carry over.
- The fresh account given by default when the window closes, and the deactivation of the personal account.
- An admin or help channel for questions.